**Decision guide: admin console or managed file for `availableModels`?**

Claude Code's `availableModels` setting is an allowlist of the models users may select. You can deliver it as server-managed settings from the claude.ai admin console, or through MDM or managed settings files. A surface enforces the list it is given, so choose the route that actually reaches your sessions.

*How do the sessions authenticate?* Admin console delivery works only if the session fetches its settings with an eligible login to your organization or with an OAuth token issued for it. A fleet on API keys needs MDM or managed settings files, and this holds equally for keys configured directly and keys produced by an `apiKeyHelper` script.

*Which provider serves the models?* Use MDM or managed settings files for third-party providers such as Amazon Bedrock, Google Cloud's Agent Platform, Microsoft Foundry and Claude Platform on AWS.

*Where does the session run?*

- **CLI, IDE, Desktop local sessions, Agent SDK or non-interactive runs:** both routes are enforced, so the two answers above decide.
- **Cloud sessions from the web, mobile or the Desktop app:** choose server-managed settings. The default home of these sessions is an Anthropic-managed VM, which device-deployed files never reach. Expect no server-managed delivery to Claude Tag sessions, or to sessions on a self-hosted runner using Amazon Bedrock or Google Cloud's Agent Platform.
- **SSH sessions in the Desktop app's Code tab:** the session executes on a remote host, so the managed settings file that counts is the one on that host. A higher-ranked source, server-managed settings for example, takes priority over it.

An organization whose developers sign in with eligible logins and use cloud sessions, while its automation runs on API keys, needs both routes.